Ten internal systems at a catering group already reach Claude, and the kitchen scheduling team wants an eleventh connection of its own. claude.ai answers **Limit of 10 tunnels reached**.

This is the cap on MCP tunnels in a Claude Enterprise organization, and an Owner has two options. One is to ask the Anthropic account team about the limit. The other is to remove a tunnel that the organization doesn't use, together with the person who runs that tunnel's stack (its deployed components).

Removing a tunnel archives it, and archiving is permanent, so it isn't a way to park a tunnel for later. Setup against an archived tunnel fails with a 400, and the fix is a new tunnel. The message **This organization already has the maximum number of tunnels it may create** has the same fix as the limit of 10.